# How to prepare a notebook for the Claude Cookbook Text to SQL guide

These steps set up the Python environment for "Text to SQL with Claude", the Claude Cookbook guide published on September 23, 2024. Text to SQL means turning a natural language question into a SQL query.

**1. Install the packages.** Five libraries go in with one notebook command. You may need to restart the kernel afterward to use the updated packages.

```python
%pip install -q anthropic pandas voyageai matplotlib seaborn
```

**2. Set both API keys.** The notebook stores two keys as environment variables: `ANTHROPIC_API_KEY` for Claude and `VOYAGE_API_KEY` for Voyage. Replace each placeholder string with your own key.

```python
import os

os.environ["ANTHROPIC_API_KEY"] = "YOUR_ANTHROPIC_API_KEY"
os.environ["VOYAGE_API_KEY"] = "YOUR_VOYAGE_API_KEY"
```

**3. Create the client and name the model.** With the environment variable already set, the Anthropic Python client is constructed with no key argument. A constant holds the model ID.

```python
from anthropic import Anthropic

client = Anthropic()
MODEL_NAME = "claude-sonnet-5-5"
```

**4. Continue through the stages in order.** The remaining setup work is a test SQLite database that the whole guide uses. After it come these stages:

1. Creating a basic Text to SQL prompt
2. Improving the prompt with examples
3. Using chain-of-thought prompting
4. Implementing RAG (Retrieval Augmented Generation) for complex database schemas
5. Implementing query self-improvement
6. Evaluations

A closing part called "Further Exploration & Next Steps" follows the evaluations.